**Worked example: starting an agent run against stub credentials**

A developer has changed the server code of copilot-kit-ag-ui, the CopilotKit finance assistant demo in Anthropic's claude-quickstarts repository. She has no API credentials on this machine and wants to know whether a chat request still travels from the HTTP route to the Anthropic SDK.

Her first need is a server that boots. The demo server requires an agent identity, from either a `claude-lock.json` file or three ID environment variables, and it fails to boot on purpose when both are absent. The lock file is created by `ant apply agents environments`, which she has not run, so she supplies stub values for `ANTHROPIC_ENVIRONMENT_ID`, `ANTHROPIC_AGENT_ID` and `ANTHROPIC_AGENT_VERSION`. She also sets a placeholder `ANTHROPIC_API_KEY` and `PORT=8799`.

Next she starts a run. The request is `POST :8799/api/copilotkit/agent/financial-assistant/run`, and it carries an AG-UI body, the JSON shape shown here:

```json
{"threadId":"t1","runId":"r1","messages":[{"id":"m1","role":"user","content":"hi"}],"state":{},"tools":[],"context":[],"forwardedProps":{}}
```

The body identifies the thread and the run, and each entry in `messages` has an `id`, a `role` and `content`. In this probe `state` and `forwardedProps` are empty objects, while `tools` and `context` are empty arrays.

The response is an SSE (server-sent events) stream containing a `RUN_ERROR` event with a 401 from Anthropic. No live turn happened, yet the demo's `verify` skill counts this outcome as a pass. The request got as far as the AG-UI adapter and the rejection came from Anthropic, which the skill takes as proof of the full route-to-SDK path.